The new version of projects (beta) in Claude Enterprise restricts project tags, the codes used for spend reporting. Only the project's creator or an Admin API key can tag such a project, and projects protected with trusted devices can't be tagged yet. Upgrading a project to the new version copies its tags, but projects upgraded on or before November 30, 2026 may need their tags added again.